**`web_fetch.url_sources.client_tool_results`**

`client_tool_results` is a read-only attribute of the `anthropic_beta_agent` data source, which retrieves a Managed Agents agent in the Anthropic Terraform provider (public beta). It reports which custom tools' results contribute URLs that the agent's web_fetch tool may fetch. The attribute is null when it has not been set, and in that case the results of every custom tool are allowed to contribute URLs.

```
tools.agent_toolset_20260401.configs.web_fetch.url_sources.client_tool_results
```